A bookkeeper's Zoom Mail inbox fills with supplier invoices, and her nephew offers to write a script that sets up sorting rules, shows the ones already in place and clears out stale ones. In Zoom Mail these rules are email filters, and each filter endpoint has its own granular OAuth scope, a permission name for that call.

The granular scopes reference in the partner-built Zoom plugin, part of Anthropic's knowledge-work-plugins repository, lists `email:write:setting_filter` for creating a filter, `email:read:setting_filter` for getting a specified one, `email:delete:setting_filter` for deleting one and `email:read:list_setting_filters` for listing them. An `:admin` variant exists for each, for example `email:delete:setting_filter:admin`.

His script creates, lists and deletes, so three scopes match its calls. He adds `email:read:setting_filter` if the script will also fetch one particular filter.